**Server API key and worker machines (self-hosted Managed Agents)**

The server API key authenticates clients to a self-hosted Claude Managed Agents server, and it should be kept off the machines that run workers. Workers belong in a container or VM that holds nothing you need to protect. A worker started from your shell gives the agent an unrestricted shell that runs as you, so the agent's commands can read everything you can. On the machine running the quickstart stack, that includes the keys in `.env`, so prefer a disposable machine for a local experiment.